Two log files, two formats, and no shared timeline: that is how a bookkeeping tool for freelancers records its use of the Claude API. One file covers single Messages API requests that categorize receipts. The other covers Managed Agents sessions that reconcile a whole month of transactions.

Both workloads can move to OpenTelemetry tracing. On the Claude API, it is available for the Messages API and for Managed Agents, on all models. A trace is the full record of one request through the system, and a span is one step inside it. A Managed Agents session gets a span for each Sessions API request and a turn span for each agent turn. To gather one reconciliation session across all its threads and traces, the developer groups spans by `anthropic.session.id`.